**When a developer pays by invoice and buys no credits**

Some organizations that build on the Claude API never purchase prepaid credits, and Anthropic sends them an invoice for the API usage instead. Claude Platform OAuth, a beta service, calls this case invoiced billing. For a Linked billing app, the organization in question is the one that develops the app. That developer follows different steps for publishing the app and for changing it once it's live.